YMCA South Australia writes tender submissions, which are proposals to win and retain government contracts. With Claude, the nonprofit reported 20–30% time savings on tender content creation, along with measurable improvements in submission quality. Its Claude case study also describes work that once required contracted developers and is now handled internally, including HTML/CSS development, email template coding and integration troubleshooting.